Last month a flooring showroom's developer built an agent for internal chores with browsing turned off. Now the sales manager wants a report of what competitors charge for oak planks today, and the developer is tempted to reuse that agent.

It doesn't suit the job. In Claude Managed Agents, an `agent_toolset_20260401` entry whose `configs` set `web_fetch` and `web_search` to `"enabled": False` leaves the agent without the tools for reading live prices. A competitor-pricing agent needs both enabled. In Python:

```python
agent = client.beta.agents.create(
    name="Price Reporter",
    model="claude-opus-5-6",
    tools=[{
        "type": "agent_toolset_20260401",
        "default_config": {"permission_policy": {"type": "auto"}},
        "configs": [
            {"name": "web_fetch", "enabled": True},
            {"name": "web_search", "enabled": True},
        ],
    }],
)
```

If the environment uses `limited` networking, the competitors' sites must also be in `allowed_hosts`, or the tools return nothing. Under the `auto` policy, a call can pause for approval; unattended runs should answer `deny`.